**What is the Payhawk plugin I see in the Claude marketplace?**

Payhawk is a spend management platform, and its plugin brings that spend management into Claude. The listing at claude.com/marketplace/plugins/payhawk carries the tagline "Ask and act on company spend: cards, invoices, travel". According to the listing, you can ask Claude in plain language about six kinds of things and get a clear answer: expenses, corporate cards, balances, budgets, suppliers and subscriptions. As the tagline says, the plugin covers acting as well as asking, with uses described for employees, for managers and approvers, and for finance teams. An active Payhawk account is required.